Claude Haiku 5.5 and Claude Sonnet 4.6 have matching size limits on the Claude API: a context window of 1M tokens and a maximum output of 128K tokens. One caution applies to Claude Haiku 5.5. Its tokenizer, which converts text into the tokens that these limits count, is a newer one and counts the same text as about 30% more tokens.